**How to Test and Debug a Claude Code Plugin Hook**

These steps follow the hook-development skill of the plugin-dev plugin in anthropics/claude-plugins-official. A command hook is a bash command that Claude Code runs on an event, and it receives its input as JSON on stdin.

1. Run the script by itself. Pipe sample JSON into it and print the exit code:

```bash
echo '{"tool_name": "Write", "tool_input": {"file_path": "/test"}}' | \
  bash ${CLAUDE_PLUGIN_ROOT}/scripts/validate.sh

echo "Exit code: $?"
```

2. Confirm that the hook's output is valid JSON by capturing it and passing it to `jq`:

```bash
output=$(./your-hook.sh < test-input.json)
echo "$output" | jq .
```

3. After editing the hook configuration or scripts, exit the Claude Code session.

4. Restart with `claude` or `cc`, which loads the new hook configuration.

5. Check what Claude Code reports at startup, when it validates hooks. According to the skill, invalid JSON in hooks.json makes loading fail, a missing script produces a warning, and syntax errors are reported in debug mode.

6. Use the `/hooks` command to review which hooks the current session loaded.

7. Test the hooks in debug mode:

```bash
claude --debug
```

The skill says to look in the debug output for four things: hook registration, execution logs, the input and output JSON, and timing information.